# True or False: Six Claims About Claude Platform on AWS

**1. "Every first-party Claude API feature is available on Claude Platform on AWS."** False as worded. Anthropic operates the service, so its API surface tracks the first-party API with same-day parity, but individual features can be exceptions.

**2. "Claude Platform on AWS replaces Amazon Bedrock."** False. Both exist side by side. A need for AWS-native IAM and billing with full Anthropic API parity points to Claude Platform on AWS, and a need for Bedrock's own ecosystem points to Bedrock.

**3. "In Java, the AWS artifact is versioned independently."** False. `com.anthropic:anthropic-java-aws` is added next to `anthropic-java` at a matching version. After `import com.anthropic.aws.backends.AwsBackend;`, the client is built with `AnthropicOkHttpClient.builder().backend(AwsBackend.fromEnv()).build()`.

**4. "A Ruby client can be created without arguments."** True, provided `AWS_REGION` and `ANTHROPIC_AWS_WORKSPACE_ID` are set. After `gem install anthropic aws-sdk-core`, call `Anthropic::AWSClient.new`. Otherwise, pass `aws_region:` and `workspace_id:`. The spelling `AwsClient` produces a `NameError`.

**5. "The Go AWS client comes from the Go SDK module itself."** True. Run `go get github.com/anthropics/anthropic-sdk-go/v2`, write `import anthropicaws "github.com/anthropics/anthropic-sdk-go/v2/aws"`, and call `anthropicaws.NewClient(ctx, anthropicaws.ClientConfig{})`.

**6. "If the `ant` CLI raises no error, it is configured for Claude Platform on AWS."** False. An absent workspace ID causes no exception, which is why `ant auth status` should be run to confirm. With `AWS_REGION` and `ANTHROPIC_AWS_WORKSPACE_ID` both set, there is no client to construct, and all `ant` commands except `ant beta:worker` are directed to Claude Platform on AWS.